**Starting a remote session in a subfolder**

A new session opened from claude.ai/code can begin in a subfolder of the one that `claude remote-control` runs in. Claude Code v2.1.334 or later is the minimum for this to work, although the feature itself was listed in the 2.1.339 release (December 7, 2026). The subfolder is chosen with Remote Control's folder picker for new sessions.